**Turning a server URL into a valid tunnel upstream**

An internal MCP server's address often gets copied as `http://10.2.0.7:8000/mcp`. The proxy in MCP tunnels on Claude Platform (research preview) rejects that at config load, reporting `invalid upstream (must be scheme://host:port)`, because of the path. Dropping the port is not allowed either: it is mandatory. The acceptable value is `http://10.2.0.7:8000`. It goes in as a plain string keyed by a subdomain or full hostname, with no list syntax, in the flat string map called `routes`.